**Q: Node.js code for a Zoom App PKCE pair?**

PKCE (Proof Key for Code Exchange) needs a secret verifier and a challenge derived from it. The Zoom Apps SDK OAuth reference in the partner-built Zoom plugin, found in Anthropic's knowledge-work-plugins repository, builds both with Node's `crypto` module:

```javascript
const crypto = require('crypto');

const verifier = crypto.randomBytes(32).toString('hex');
const challenge = crypto.createHash('sha256')
  .update(verifier)
  .digest('base64url');
```

The verifier is 32 random bytes written as hex. The challenge is the SHA-256 hash of that verifier, encoded as `base64url`. Keep the verifier server-side and send only the challenge with the authorization request.